Owen maintains a "stop" button in an internal research app. He asks whether pressing it on an idle agent run could cause the run's sandbox to be started up again.

For Claude Managed Agents on Amazon Bedrock, the answer depends on what the Send Events request contains:

```
POST /anthropic/v1/sessions/{session_id}/events
```

This request tries to start the session's sandbox if none is running, with one exception: a request that holds only `user.interrupt` events. Owen's button avoids the start attempt as long as it sends nothing but `user.interrupt` events. If he puts any other event into the same request, the exception no longer applies, and the request tries to start the sandbox when none is running.